**Q: Beyond naming fonts, what does Anthropic tell Claude about pairing, weights and sizes?**

Anthropic's example prompt `<use_interesting_fonts>`, in the article "Improving frontend design through Skills" (November 12, 2025), pushes for contrast. Fonts should be paired as display with monospace, serif with geometric sans, or one variable font used across weights. Weights should sit at the extremes, and size steps should be large. It ends by asking for a single distinctive font, loaded from Google Fonts:

```
Pairing principle: High contrast = interesting. Display + monospace, serif + geometric sans, variable font across weights.

Use extremes: 100/200 weight vs 800/900, not 400 vs 600. Size jumps of 3x+, not 1.5x.

Pick one distinctive font, use it decisively. Load from Google Fonts.
```